A computer science lecturer is revising a final-year course and wonders which skills her students will lean on when AI produces much of the code. Anthropic offered one view in its January 21, 2026 article "Eight trends defining how software gets built in 2026." It described the software development lifecycle, the full process by which software gets built, as undergoing one of its most significant changes since the graphical user interface. According to Anthropic, engineers are shifting from writing code to coordinating agents that write code. Their own expertise goes to three things: architecture, system design and strategic decisions. If the lecturer accepts Anthropic's description, those three subjects and the coordination of coding agents are the places where her graduates' work is heading.